Email Marketing Skills - Automations.app, Poptin's plugin in the Claude marketplace, includes auditing of email deliverability among its tasks. That audit takes in SPF, DKIM and DMARC, which the listing names as part of what gets checked. Deliverability review sits in the plugin next to its skills for planning campaigns and drafting emails.